**Signs that a handover to Claude is complete**

Three signs show that Claude has taken on a continuing responsibility. A message stating its goal, ownership and escalations sits in the channel. Claude has acted on that message one time unprompted. It has also raised a decision with the person rather than settling it alone. These are the completion criteria for the Claude Tag course exercise on handing over an ongoing job, which is first checked a few days in.